A machine learning engineer has a line in her shell profile that points Claude Code at her team's own cloud account. She added the same variable in Claude Desktop's Settings, yet sessions in the Code tab keep using the company's provider.

In a third-party (3P) deployment, neither place has any say. Claude Desktop v2.9939.2 (2026-09-24) changed Code tab sessions to ignore every Claude Code provider-selection environment variable set in the user's own environment or in the app's Settings. Most of them were already ignored before that release. The managed configuration, which the organization controls, alone selects the inference provider, the service that runs the model. If her team needs a different provider in the Code tab, she asks her administrator to change the managed configuration.